# Decision guide: which part of the Claude Text to SQL guide fits your need

Mahesh Murag's Claude Cookbook guide "Text to SQL with Claude" (September 23, 2024) teaches the conversion of natural language questions into SQL. Its headline techniques are RAG, chain-of-thought prompting and self-improvement, and its Python code runs on `claude-sonnet-5-5`.

**Does Text to SQL suit your users?** It fits when colleagues without SQL knowledge need answers from a database, since they can ask without learning the syntax. It also fits data analysts and scientists who want to prototype queries quickly in natural language.

**Where should you look in the guide?**

| Your situation | Stage of the guide |
|---|---|
| You need data to experiment on | Setup of a test SQLite database |
| You have no prompt yet | Creating a basic Text to SQL prompt |
| You want a better prompt | Improving the prompt with examples, followed by chain-of-thought prompting |
| Your database system or schema is complex | RAG for complex database schemas |
| You want Claude's queries refined after a first attempt | Query self-improvement |
| You want to assess the results | Evaluations |

The table rows follow the order in which the guide builds its system.

**RAG or self-improvement?** The two address separate problems. RAG stands for Retrieval Augmented Generation, and the guide uses it to handle more complex database systems and schemas. Self-improvement refers to iterating on Claude's outputs, meaning the SQL queries it has generated. Choose the RAG stage when the difficulty lies in the database's structure, and the self-improvement stage when the aim is to revise a generated query. The guide implements both in one progression, with RAG first.